**Approval for Filesystem Server operations in Claude Desktop**

The MCP Filesystem Server, a local Model Context Protocol server that lets Claude Desktop read, create, move and search files, works under the user's approval. Before executing any file system operation, Claude asks the user for permission. Read each request carefully before you accept it. Denying is always an option when you are not comfortable with the proposed action, so you keep control over what Claude does to your files.